The DocSend connector for Claude, which connects Claude to Dropbox DocSend, includes six tools for listing, permissions, engagement and contacts. Four begin with "list": `list_spaces`, `list_space_events`, `list_visits` and `list_space_permissions`. The other two are `set_space_permission_visibility` and `search_contacts`. They appear among the 19 tools in the connector's Claude marketplace listing.